**How to take a dashboard from idea to custom domain with the Spacefast plugin for Claude**

This walkthrough follows the abilities that the Spacefast listing in the Claude marketplace describes, using a dashboard as the example.

1. **Connect the account.** Publishing and managing a team's Spaces are done by connecting a Spacefast account.
2. **Pick a starting point.** Build the dashboard inside the Claude conversation, or supply one that you made earlier. The listing supports both.
3. **Publish.** Spacefast publishes the dashboard so that it can be shared.
4. **Refine through chat.** Ask for different content or a different design, and share a preview of the result.
5. **Decide on the audience.** The plugin lets you choose who can open the work. Its listed tools that relate to access include `approveSpaceAccessRequest` and `checkSpaceGrantAccess`, alongside team tools such as `acceptTeamInvitation` and `addSubTeamMember` and the transfer tools `acceptSpaceTransfer` and `cancelSpaceTransfer`.
6. **Connect your own domain.** For domains and DNS (the Domain Name System), the plugin's tools include `checkDomainAvailabilityBatch`, `addSpaceCustomDomain`, `attachDomainDnsProviderZone` and `applyDomainDnsRecordBatch`.
7. **Roll back when needed.** If a later change turns out badly, the listing says that you can restore an earlier version.